**The Claude Desktop `.pkg`, version 7.37095.0 or later**

The `.pkg` of Claude Desktop 7.37095.0 or later lets a standard account on a Mac get automatic updates with no administrator prompt. For third-party (3P) deployments, two exceptions remain. On a Mac that several people use, macOS can still ask standard users for an administrator's name and password. On a Mac with a bootstrap server or the admin console, macOS can ask a user until the app has downloaded the server's or console's configuration once for that user.